# True or false: self-hosted Claude Managed Agents on Docker Compose

Each statement concerns the Compose development stack of self-hosted Claude Managed Agents, driven with the `ant` CLI. A sandbox container is the container in which a session's tools run.

**1. A `404` during `ant apply --yes quickstart-agent.md` means the agent file must be applied again.**
False when the `404` comes with the warning `could not determine the organization and workspace`. Your own server is expected to trigger that warning, and the command continues and creates the agent.

**2. One sandbox container serves a session from beginning to end.**
False. About a minute after a turn ends, the container exits. The next message in that session brings up a new one.

**3. An empty result from the following command shows that sandboxing is broken.**

```bash
docker ps --filter label=cma-server.sandbox
```

False. The filter matches the label that sandbox containers carry, but the container may already have exited. Ask the agent to run `hostname` once more and repeat the command during its reply. The list then shows the container that the agent reported.

**4. The terminal used for `ant` is a bad place for `docker compose up`.**
True. That terminal exports `ANTHROPIC_BASE_URL` and `ANTHROPIC_API_KEY` for your server. Compose would hand both values to the server, which would then call itself rather than the Claude API. Use two terminals in the `compose` directory, one for `docker compose` and one for `ant`.

**5. The server's browser console is read-only.**
False. A session's page updates while the agent works and accepts messages to the agent. The console, which needs single sign-on, can also create agents and start sessions.